**Why did a 200-row eval cost more than 200 requests?**

*Asked:* My results file for a Claude API eval has 200 scored rows, yet the spend looks higher than that. I suspect retries, but I can't see them anywhere.

*Answered:* If the runner retries transient errors without logging the fact, the extra attempts are invisible until the bill arrives. Have the runner write the attempt count onto every result row. Comparing attempts run with attempts scored then becomes something you read straight from the data.

The per-row count has a second use: it lets you exclude retries from latency. Model latency should time only the final successful request, since otherwise whichever variant hit more transient errors looks slower.